A platform architect named Kenji is writing a planning memo. His company will use Model Context Protocol (MCP) servers both from unattended jobs and from employees' desktops, and he needs to list which official add-ons exist for authorization beyond an ordinary user consent flow.

The list has two entries, both in the modelcontextprotocol/ext-auth repository on GitHub. OAuth Client Credentials handles machine-to-machine authentication with the OAuth 2.0 client credentials flow and needs no user interaction, so it matches the unattended jobs. Enterprise-Managed Authorization gives centralized access control through an enterprise identity provider (IdP), so it matches employees who reach MCP servers through their organization's IdP. Kenji's memo should also say that each of the two needs explicit support from the MCP client; neither is active by default, and support differs from client to client.